A meeting-notes product logs how quickly each reply was served by timing it with a stopwatch in code. The developer wants a real answer on whether a reply ran fast, including when a backup model stepped in after a refusal.

The Claude API reports this in `usage.speed`, the response field that shows which speed ran. Reading it replaces the timing guess for requests that combine fast mode with fallback, the retry of a refused request on another model.

Streaming has a limit. In a stream, `usage.speed` keeps the value from the first event. If a fallback model takes over later in the stream, no field shows the speed that it ran at. A streamed summary that began fast therefore keeps that value after a handover, and the log should record it as the starting speed only.